**When Claude Code's history no longer fits what the API expects**

A Claude Code conversation carries tool calls (`tool_use` blocks), their outputs (`tool_result` blocks) and Claude's reasoning (`thinking` blocks). If that sequence departs from what the Claude API expects, the request fails with a 400. The message may mention `tool use concurrency issues`, an `orphaned tool_result in conversation history`, a `duplicate tool_use ID in conversation history`, an ``unexpected `tool_use_id` found in `tool_result` blocks``, or `thinking blocks ... cannot be modified`. These are different wordings of a single condition, called a tool use or thinking block mismatch.